Draup for Sales answers questions about whole industries as well as single accounts. Draup's listing in the Claude marketplace calls these industry views, and each concerns a vertical, meaning an industry sector. The views cover the vertical's top priorities, its IT spend, its outsourcing vendors, its top employers, and the companies in it that are fast-growing or shrinking.